**Q: I was browsing Anthropic's claude-desktop-buddy repo on GitHub and found a folder called `characters/bufo`. What is it?**

That folder holds Bufo, a frog character supplied as an example character pack for the desk pet in claude-desktop-buddy. The desk pet is an ESP32 device that Anthropic built as a sample of hardware connected over BLE to Claude for macOS and Windows. It sleeps when nothing is happening, wakes when sessions start, and lets its owner approve or deny permission prompts from the device itself. A character pack is a set of GIFs plus a manifest that maps them to the pet's states, and `characters/bufo` is one example of such a pack.